**Error reference: `cmek_key_disabled` (400)**

`cmek_key_disabled` comes with this message:

```text
Customer-managed encryption key is disabled or revoked. Re-enable the key to restore access.
```

It is a 400 error seen after customer-managed encryption key (CMEK) setup, and it means your key management service refused Anthropic's call. Work through four causes in this order:

1. The key is disabled.
2. Anthropic's access to the key was removed.
3. On AWS KMS, the key policy lists workspaces but omits this one.
4. On AWS KMS, an IP condition blocks Anthropic's outbound IP addresses.